**`jq` prints Claude's answer wrapped in double quotes. Can I get only the bare first piece of text?**

Yes, with the `-r` flag, which strips the JSON quotes. Capture the Claude Messages API response in a variable using `curl -s`, then select the first block in `content` whose `type` is `text` and print its `text` field:

```bash
response=$(curl -s https://api.anthropic.com/v1/messages \
  -H "Content-Type: application/json" \
  -H "x-api-key: $ANTHROPIC_API_KEY" \
  -H "anthropic-version: 2026-10-21" \
  -d '{"model":"claude-opus-5-6","max_tokens":16000,"messages":[{"role":"user","content":"Hello"}]}')

echo "$response" | jq -r 'first(.content[] | select(.type == "text")).text'
```

Because the response sits in `response`, further `jq` commands can read other fields from it without a second request.